**The web-search toggle and its tier-mates**

Toggling web search on or off between Claude API requests invalidates the system and messages prompt caches while the tools cache survives. Three other changes behave identically:

- toggling citations
- changing `speed`
- editing the content of the system prompt

The prompt cache has three ordered tiers (tools, system, messages), and these four changes take effect from the second tier downward, leaving only the cached tool definitions reusable.